Claude for M365 spans may reach your OpenTelemetry collector with prompts, tool inputs and outputs, and document URLs, yet with no Claude user identity. That is the expected audit trail of a direct-provider deployment, meaning one on Bedrock, Vertex AI, Foundry, or a gateway, except where members sign in through the Enterprise Admin Console. To attribute the spans anyway, one option is to add a resource attribute whose value differs for each user, which the key `otlp_resource_attributes` does.